An older `0.0.x` build of NVIDIA's OpenShell runtime cannot be used with the Claude Managed Agents quickstart in anthropics/claude-quickstarts, because its command-line interface differs from the one the quickstart expects. To get a compatible version, the setup walkthrough has Claude ask the user first and then run a pinned installer:

```sh
curl -LsSf https://raw.githubusercontent.com/NVIDIA/OpenShell/v0.1.2/install.sh | OPENSHELL_VERSION=v0.1.2 sh
```

Afterward `openshell --version` prints `openshell 0.1.2`, which falls in the required OpenShell `0.1.x` series.